**If I restrict which Git repos can be added as plugin marketplaces in Claude, does that lock down everything?**

Not everything. A Team or Enterprise organization can define an allowlist, a blocklist, or both; neither exists by default. After you set one, Claude checks each Git repository that someone adds as a marketplace in claude.ai and refuses any that the lists don't permit. A repository appearing on both lists gets refused.

Some things in claude.ai escape the check, such as:

* Anthropic-built marketplaces, which are those under **Browse Anthropic sources**
* Marketplaces added before you set or changed the lists, which stay in place
* Uploaded plugins

Be aware that Claude Code applies the same lists to its own marketplaces, Anthropic's official one included, so plugins installed there from unpermitted marketplaces stop loading.